"The app never got the full answer, so why was my second attempt refused?" asks the developer of a grain-price assistant for a farmers' cooperative. A streamed reply broke off in a field with weak signal, and the identical request came back as an error.

The assistant uses message threads on the Claude API, a beta feature (header `message-threads-2026-08-12`) in which a continue request sends only new messages and each response `id` can be continued once. A lost connection says nothing about the server's progress. The server may still have been generating the response when the link dropped, or it may already have saved it. That is why a retry can return `thread_continue_in_flight` or `thread_already_continued`.

Replaying your exact copy of the conversation is safe. Send all of it, with `system` and `tools`, in a new `"thread": {"type": "create"}` request, then continue from the new response `id`.